Should a team test the savings ideas it already has, or let a tool go looking? A Claude API project that has an eval can do either. If the cost review produced a shortlist of levers (candidate changes such as caching or lower effort) and the team wants those measured, the validation step of `/claude-api cost-optimize` handles it, one change at a time, kept or reverted. For a search that is run separately from that shortlist, the command is `/claude-api hillclimb` with the goal "Cut cost per request".